No options, one price per item, and every figure available is the catalog a commerce agent is assumed to have unless the user says otherwise. A real catalog may sell by size, color, or tier, stored as a product shell with variants, as rows sharing a group key, or as parent and child records. Prices may vary by request, items may have several sellers, and a merchant platform may lack some figures. Question 10 of `/scaffold-commerce-agent` in anthropics/commerce-agents covers these points, and its domain answer fills `domain_search_notes` and `domain_rules`.